Two different parties can block a request to attach your own Amazon S3 bucket to a workspace under Enterprise Frontier Safeguards (beta), and the Claude Admin API reports each with its own code. If Anthropic hasn't approved your organization to switch off Anthropic Human Review, the failure is `approval_required`. If the refusal comes from a policy of your organization, such as one that makes Anthropic Human Review mandatory, the failure is `workspace_policy_violation`.